**The `usage` block as the source of eval token counts**

The `usage` block in a Claude API response reports the tokens that a request consumed. An eval (a scored test set run against a Claude application) should record four counts from it for every result row: input tokens, output tokens, cache-read tokens and cache-write tokens. These figures come from the API itself, so they replace any count estimated from string length. Such estimates carry enough error to reverse a cost comparison between two variants.